**Q: My machine has no OS keychain. I figured mcpdo would keep secrets in memory so nothing touches disk. Is that what happens?**

No. On a host without a keychain, the MCP Inspector v2 mcpdo tool falls back to the shared `secrets.json` file, which is plaintext unless you supply a key. It never picks the memory store automatically. The `mcpdo` commands and the background daemon `mcpdod` are separate processes, so a per-process store could not carry a token from one to the other.

An explicit choice is still honored: setting `MCP_INSPECTOR_SECRET_STORE=memory` wins over the fallback. Watch for the store warning when you connect, because mcpdo prints it once per `connect` and not on every command.